How long should a developer expect to wait after submitting Claude API requests for asynchronous batch processing? Usually under an hour, since the majority of batches finish inside that window. A schedule still has to allow for the slow case, where processing can run for as long as 24 hours. Those timings belong to the Message Batches API (`POST /v1/messages/batches`).